How can a developer tell what vanished? A flight-simulator briefing assistant on `claude-mythos-5-2` got past its 400 errors by sending `prefix_mismatch_behavior: "drop_block"` with the beta header `anthropic-beta: thinking-binding-controls-2026-08-01`, and the team wants a log of the reasoning lost per request.

The Claude API reports it. When thinking blocks fail preserved thinking's prefix check (content before them changed), the request succeeds and its `input_transformations` array lists every block the API dropped.

The log will show repeats. Suppose thinking 1 and thinking 2 came before the change. The first request with `"drop_block"` drops both, and Claude produces thinking 3. The next drops 1 and 2 again, keeps 3 and adds 4. The one after that keeps 3 and 4. Thinking produced after the change survives, unless the code changes something again; a change on every turn loses earlier thinking every turn.